**A name and a description are enough to start**

To work out which Agent Skills it can use in the Claude API, Claude loads just two pieces of information per Skill at startup: what the Skill is called and a description of it. Together these make up the Skill's metadata. A developer can retrieve that metadata directly by listing Skills through the Skills API, for example the Anthropic-managed ones such as `pptx` and `xlsx`.